The Cost fields line in the Infor M3 version of the Claude for Manufacturing plugin's ERP scope section records standard cost as not available from M3 and notes that it is on the gaps list. Last purchase price is taken from purchase order lines instead.

```markdown
- **Cost fields:** standard cost - not available from M3 (on the gaps list) -
  last purchase price from purchase order lines
```